**Server-side fallback: two possible endings**

Server-side fallback, in beta on the Claude Messages API, begins when the app sends a request containing `fallbacks` and the requested model declines it. The API then passes the same request to the fallback model. From there, one of two results reaches the app. If the fallback model answers, the app gets that answer with a `fallback_message` entry in `usage.iterations`. If it declines too, the app gets the last refusal.